**`GET /v1/organizations/plugins` gives me a 404. Doesn't that mean my URL is wrong, or that we're the wrong org type?**

It could mean the Plugins API is not enabled for your organization. The API returns `404` when a resource is not found, and also when it isn't enabled, so that the endpoints read as nonexistent.

The wrong organization type produces a different status. An organization that is not a Claude Enterprise organization gets `400` with `this endpoint is not supported for this organization type`. The other general causes of `400` are invalid input, an operation that does not apply to the plugin or marketplace, and a query parameter that the endpoint does not recognize.